An artifact made in a Claude chat before September 16, 2026 counts as a legacy artifact, and the place to look for its text is usually the chat itself. Such artifacts, along with deleted ones, are omitted from the list of artifacts in a Team or Enterprise organization data export. For artifacts that are listed, the Primary Owner receives a link apiece and possibly details including view counts, the number of people it is shared with, dates, type, title, and description.